**Q: Someone told me Anthropic's Small Business plugin is supposed to check that the Zoho account belongs to the right company before it reports anything. Is that true?**

Yes. The plugin's `crm-of-record.md` file tells its skills to verify the organization before any CRM record contributes to an answer. For Zoho CRM, the check uses `getOrganization`, which returns the company name on the account.

The skill compares that name with the business it is working for. If the two don't match, the instruction is to stop and say so. Carrying on would mean reporting another company's pipeline as though it were the owner's, and the file rules that out.